`{role: "system", ...}` as an entry inside the Claude API `messages` array is called a mid-conversation system message. It delivers an operator instruction that arises after the chat has started, such as a mode switch or injected state. Compared with editing the top-level `system` field, it has two advantages: the cached prefix of the prompt is preserved, and the instruction carries operator authority. Support is limited to some models. The entry must follow a user message, or an `assistant` message ending in server-tool use. It must be last or be followed by an `assistant` turn, and it can never be `messages[0]`.